Claude for Education is the form of Claude, Anthropic's AI assistant, that a student reaches through an account sponsored by their university. The plan comes with a standard set of features, but a university may customize some of them or apply its own policies to the account. For that reason, the experience at one institution can differ from the general feature list. The university's IT department is the place to ask for institution-specific guidelines about Claude for Education.